The `ensureAuthorized` middleware in the partner-built Zoom plugin's in-client OAuth example (anthropics/knowledge-work-plugins, `zoom-apps-sdk` skill) has two failure responses, both with HTTP status 401. When `req.session.tokens` is missing, it returns `{ error: 'Not authorized' }`. When it tries to renew a token expiring within 5 minutes and the `refreshTokens(req)` helper throws, it returns `{ error: 'Token refresh failed' }`. Each response is returned immediately, so `next()` is not called in either case.

```javascript
if (!req.session.tokens) {
  return res.status(401).json({ error: 'Not authorized' });
}

if (req.session.tokens.expires_at < Date.now() + 300000) {
  try {
    await refreshTokens(req);
  } catch (error) {
    return res.status(401).json({ error: 'Token refresh failed' });
  }
}
```